`next_message`, `feed_messages` and `runner.params.update(...)` together give manual control over the Ruby SDK's tool runner, a beta helper for tool-calling loops on the Claude API. The first steps the runner once, and by the time it returns, that turn's assistant message and tool result are already appended. The second injects follow-up messages between turns. The third changes request parameters in place.

```ruby
message = runner.next_message
puts message.content

runner.feed_messages({role: "user", content: "Also check Madrid."})
runner.params.update(max_tokens: 2048)

runner.run_until_finished
```